**Lifetime of a CA under the "Your own CA" option**

A certificate authority made for the "Your own CA" option of a Claude Enterprise MCP tunnel is valid for 5 years, and you replace it more than 90 days ahead of its expiry. You don't always need a new one. A CA that you created earlier for this option should be reused when it's active on the tunnel and setup hasn't refused it, as happens when several clusters share it. In that case, take its `ca.crt` and `ca.key`, and skip both creating a CA and adding one to the tunnel.